Editors at a crossword publisher refine their clue-writing brief as a named prompt on a Model Context Protocol (MCP) server. The developer's Python script rebuilds those messages field by field before sending them to the Claude API.

The Anthropic Python SDK has a client-side helper for this conversion. `mcp_message` turns one MCP prompt message into Claude API message format. The helpers suit cases that need prompts, since the `mcp_servers` parameter is for remote servers where only tool support is needed. With `mcp_client` as an initialized MCP `ClientSession` and `client` as an `AsyncAnthropic()` instance:

```python
from anthropic.lib.tools.mcp import mcp_message

prompt = await mcp_client.get_prompt(name="my-prompt")
response = await client.beta.messages.create(
    model="claude-opus-5-6",
    max_tokens=1024,
    messages=[mcp_message(message) for message in prompt.messages],
)
print(response)
```

The helper needs `pip install "anthropic[mcp]"` and Python 3.10 or later. An unsupported content type makes the conversion fail with `UnsupportedMCPValueError`.